**A confirmation that doesn't allow the call**

You confirm a waiting call and it still isn't allowed. One cause, on the primary thread of a Claude Managed Agents (beta) session with async tools, is that you removed the call's tool by updating the agent's tools. The server closes such a call, although possibly only when the thread runs again, for instance after the following `user.message`. Once the close happens, the script that made the call gets an error and keeps going. The session may therefore show `running` without your having sent an event.